**Tracking and limiting token use in Claude Desktop: questions and answers**

These answers cover third-party (3P) deployments and the changes in Claude Desktop v20.12914.0, released on 2026-12-31.

*How can I see what each project costs?*
The release added `claude.project.id` to the OpenTelemetry data of chats, tasks, and Code sessions in projects on the user's computer. Some of that data also carried `claude.project.name`. Chats and tasks in `managedProjects` always had the name.

*Why did a user's usage go over `inferenceMaxTokensPerWindow`?*
That setting is the per-user token limit. From this version, a user who reached it didn't always see Claude stop immediately. Claude finished the message it was writing and the steps in it, then stopped, so usage could go somewhat over. It still stopped at once in four cases: over SSH, in WSL, with a message waiting, or with work running in the background.

*Can my monitoring system tell me when someone hits the limit?*
Yes. The version added a record named `custom3p_token_limit_reached`. It went to the organization's OpenTelemetry collector when a user reached `inferenceMaxTokensPerWindow`, so that the organization's system could raise an alert.

*Did the release add any token use that users don't start directly?*
It added an automatic safety check of what Claude saves to memory in the Claude tab. Each save was checked up to twice, using tokens of one of the organization's most capable models. Anything that failed wasn't saved. Where `skillScanningEnabled` was `true`, a memory that couldn't be checked wasn't saved either.